**Q: The Skills Over MCP group started in February 2026, yet its first charter is dated April. Did it run with no charter at all for those weeks?**

It had an informal one. The group was formed as an Interest Group on 2026-02-01, and the README of its experimental-ext-skills repository served as the de facto charter before the Model Context Protocol (MCP) charter process was established via SEP-2149. On 2026-04-14 the initial Skills Over MCP charter was formalized from that README. Two days later, on 2026-04-16, the group was converted from an Interest Group to a Working Group. The experimental repository is on GitHub:

```
https://github.com/modelcontextprotocol/experimental-ext-skills
```